**I'm drawing up a list of what's under version lock in our stack. With a pinned Claude model ID, is everything on Anthropic's side locked too?**

List the model as locked and the serving layer as not locked. A Claude model ID such as `claude-sonnet-5` fixes the model weights, and Anthropic doesn't update the weights or configuration of an existing ID. Around the model sits the serving infrastructure, which includes components such as:

- the request router
- safety classifiers
- sampling logic

These can change over time no matter which ID you pin. Occasionally an update to them shows up as a minor difference in observable behavior while the ID and weights stay the same, so note that caveat next to the entry for your pinned model.